Leaving your desk doesn't mean losing sight of a running Claude task. Suppose you asked Claude on the web or desktop for a research write-up and it needs an answer from you while you're out. The same task appears on your iPhone or Android phone, where you can check progress, respond, or redirect the work. The reverse works too, because a task begun on the phone keeps going in the cloud. The app for this is Claude Mobile, used with the unified Claude experience that combines chat and Cowork in a single conversation.